Hana maintains a game studio's build tools. She wants Claude Code to pick up releases a little late, so that ones with major regressions pass her by, but she also never wants an update to install anything older than 2.1.323.

Two Claude Code settings cover this together in `settings.json`:

```json
{
  "autoUpdatesChannel": "stable",
  "minimumVersion": "2.1.323"
}
```

`autoUpdatesChannel` picks the release channel that background auto-updates and `claude update` follow. The `"stable"` channel tracks a version that is typically about one week old and skips releases with major regressions. `minimumVersion` makes those same updates refuse to install any version below 2.1.323.

Both keys can go in a user, project, local or managed settings file. `minimumVersion` limits updates only and doesn't prevent an older version from starting. Homebrew installs ignore `autoUpdatesChannel`, because there the `claude-code` cask tracks stable.